**Q: A teammate says the advisor tool can be dropped into our existing `client.Messages.Create` call like web search. Is that right for the Claude C# SDK?**

It isn't. Web search is non-beta, but the advisor tool is a beta feature in the Claude API C# SDK. Its key type is `BetaAdvisorTool20260301`, and a request that uses it goes through `client.Beta.Messages.*`.

Moving the call means changing the namespace as well. The beta path takes types from `Anthropic.Models.Beta.Messages`, which has its own `MessageCreateParams` and holds the `BetaTool*` types, and user turns there are written as `BetaUserMessageParam`. The `MessageCreateParams` from `Anthropic.Models.Messages` that your current call builds belongs to `client.Messages.*` and is the wrong one for an advisor request.